**Why did the domain fix for our Claude Enterprise MCP tunnel have me write down `setup.skip`, and when does that note get used? Argo CD here.**

You use it in the final cleanup step. At the start of a domain or ID correction, an Argo CD team makes two temporary changes. Automated sync is turned off first, because it would deploy each edit immediately. The value of `setup.skip` is then recorded, and the setting is changed to `false`. Step 5 of the credential cleanup, which follows the revocations and Secret deletions, undoes both: set `setup.skip` back to the value you noted and restore automated sync. On a research preview tunnel, the procedure requires release 3.0.0 or later.